**Q: If I give the math-olympiad skill an AIME problem where the answer is just a number, does it still run the whole proof-and-verify routine?**

No. The math-olympiad skill, part of a plugin in Anthropic's claude-plugins-official GitHub repository, handles numeric-answer (AIME-style) problems with a shorter procedure. It tells Claude to skip the proof machinery and run 5-7 solvers, which are separate agents attempting the same problem, each with a varied approach. The numeric answer is then chosen by majority vote among those solvers. A fallback covers the case where no answer wins a majority: the top 2 candidates are verified by substitution. The full workflow with adversarial verification is the route for olympiad proof problems such as IMO, Putnam and USAMO.